A hotel group's developer built a mouse-only agent for its room-management program. She expected some built-in prompt before risky steps, yet the agent clicked "Release room" and nobody was asked.

The computer toolset, a beta part of the Claude Python and TypeScript SDKs, never asks anyone for approval on its own. Approval comes only from `confirm`, a callable that the developer passes to her driver, the class that operates the desktop. The SDK runs each call that `confirm` approves. When there is no `confirm`, it runs all calls, every click included. Each computer tool the driver implements is also on by default.

To get a prompt, she supplies one. In Python, with her driver `MyDesktop` and her own `ask_user()` function:

```python
from anthropic.tools.computer import BetaComputerConfirmContext

def confirm(context: BetaComputerConfirmContext) -> bool:
    return ask_user(f'Allow the "{context.member}" tool?')

desktop = MyDesktop(display, confirm=confirm)
```